**Finding the events and the cursor in the response body**

Code that parses a page of events from a Claude Managed Agents session (beta) reads two top-level keys of a JSON object. The event objects, such as `user.message` and `agent.message` entries, sit in an array under `data`. A cursor for pagination, a string like `"page_MjAyNS0wNS0xNFQwMDowMDowMFo="`, sits under `next_page`. This object, rather than a bare array, is the body that the List Events endpoint (`GET /v1/sessions/{session_id}/events`) returns with status 200.